Finding one session's files among many volumes on a self-hosted Claude Managed Agents server takes different information on each platform. A Kubernetes operator needs the sandbox's name, because the `/workspace` volume there is called `workspace-<sandbox-name>`. Someone running Docker Compose needs the project name and the session ID instead, which together give `<project>-ws-<session-id>`. Once located, the volume should be mounted read-only for copying.